**Worked example: name folding at `tool.register`**

Claude Code's sec-default mod refuses a `user`-tier plugin (one running among the plugins a person installs) whose tool would read as a tool of a server the organization delivers. This holds even when managed settings have no `allowedMcpServers` list. The servers in question are `managedMcpServers` entries and servers of the enterprise `managed-mcp.json`.

Names are compared folded, as a model reads them. Folding has three steps:

1. Every character outside letters, digits, `-` and `_` becomes `_`, with nothing normalized.
2. The result is lower-cased.
3. Every run of `-` and `_` becomes a single `_`.

Suppose an organization delivers a server named `corp-tools`, which folds to `corp_tools`. A person's plugin registers tools as `mcp__<plugin>__<tool>`. Plugins named `Corp-Tools`, `corp_tools` or `corp.tools` all fold to `corp_tools`, so each is refused: a different case or separator does not make a different name. The mod also refuses a plugin whose name and tool together spell the server's name, and one whose tool's own name folds to nothing. A plugin the organization seats counts under its name both composed and decomposed.

If policy named a server whose name has no letter or digit, that name would fold to nothing. No name could be distinguished from it, so sec-default would refuse all `user`-tier registrations for as long as policy named it.

A later hook cannot rename its way past the check. The engine pins the tool's name at `tool.register`; a hook beneath that hands on another name fails, and the chain goes on without it. The name judged is therefore the name registered. Tools registered earlier are judged again at `tool.list`.